**Timeline: from validation to upload for an on-chain wallet batch in Tres Finance**

The tres-wallets-upload skill in the TRES Finance plugin for Claude Code is a strict sequential checklist. Its last four on-chain steps give Claude the following order of work.

**Step OC-4, validate.** All checks run, with errors gathered per row and no early abort. Each wallet needs a non-empty string for `name`, a non-empty string for `identifier` (its address), and a `parentPlatform` (its network) that appears in the `ParentPlatform` enum of the live schema.

**Step OC-5, preview.** What Claude says after displaying the rows depends on their status:

- With any errors, the user is told to correct the data and paste it again before proceeding.
- With warnings alone, meaning wallets that Tres already has, the prompt is "Ready to upload? Existing wallets will be updated. Type **yes** to confirm."
- With every row valid, the prompt is "Ready to upload N wallets to Tres Finance. Type **yes** to confirm."

**Step OC-6, final confirmation.** When `TRES_WALLET_UPLOAD_CONFIRMED:` arrives, Claude parses the JSON payload and writes a plain-text summary that counts wallets by network, in lines such as "3 ETHEREUM wallets". The upload is held until the user explicitly replies with "yes", "confirm" or "go ahead".

**Step OC-7, upload.** Each wallet goes to the `updateBatchInternalAccounts` mutation in this shape:

```json
{
  "name": "Treasury Hot",
  "identifier": "0xABCD...",
  "parentPlatform": "ETHEREUM",
  "tags": ["defi", "treasury"],
  "enforceCollectTransactions": true
}
```

The three fields checked at Step OC-4 are joined here by `tags` and by `enforceCollectTransactions`, set to `true`. An on-chain wallet carries no `platformKeys`.